**MCP tool name length limit for Anthropic's directory? And are annotations optional?**

The limit is 64 characters: under the Anthropic Software Directory Policy, a Model Context Protocol (MCP) tool name must not exceed that length, so a name of exactly 64 characters is acceptable.

Annotations are required for a listed server. MCP servers must provide all annotations that apply to their tools, and the policy singles out three in particular:

- `readOnlyHint`
- `destructiveHint`
- `title`

Treat these three as the ones to check first rather than as the complete list, because the obligation extends to every applicable annotation. Both rules are among the additional requirements the policy sets specifically for MCP servers, on top of those for all Software.